A bakery owner's nephew, Ravi, built her an ordering assistant in Python with the Claude API. When he prints the entire reply, customers see raw structure around the sentence they actually wanted.

Claude's reply comes in pieces called blocks, and `response.content` holds all of them. Text blocks contain the answer, while thinking blocks contain Claude's thinking before the answer. To show people only the answer, Ravi picks out the text blocks from the response:

```python
for block in response.content:
    if block.type == "text":
        print(block.text)
```

The check on `block.type` skips anything that isn't text, and `block.text` is what gets printed. This filter is for display only. In the saved conversation history, Ravi's app should still keep every block exactly as Claude sent it, including any that look empty.